While cleaning up old firewall rules, an analyst at an insurance broker spots one for `downloads.claude.ai`. The company's model traffic goes to its cloud provider, so she proposes deleting it. She also notices in the logs that laptops contact the host every few minutes.

The rule has to stay. Devices that run Claude Desktop on third-party (3P) and use the standard installer must be allowed to reach `downloads.claude.ai` whatever their settings are. The host serves two purposes:

- It delivers the VM workspace bundle and the Claude CLI binary, which are fetched in the background or at session start.
- It serves the Claude Code model catalog, which is signed picker metadata, polled every 5–15 minutes.

The polling fits the regular connections in her logs. She keeps the rule as HTTPS on port 443, allowed by hostname, and marks it as always required for standard-installer devices.